Finding `budget_tokens` in an inherited codebase signals a deprecated Claude API setting. The field fixes the thinking budget, an approach meant for earlier Claude models that don't offer adaptive thinking. Check the model ID next: support covers `claude-opus-4-6`, `claude-mythos-preview`, `claude-sonnet-4-6`, `claude-haiku-4-5-20251001` and `claude-opus-4-5-20251101`. The setting's name is extended thinking.